**Q: Before I switch on Claude-issued auth: what gets sent to the connector about my users, and does Claude confirm that they passed MFA?**

With Claude-issued auth, a beta option of Enterprise-managed auth on Claude's Team and Enterprise plans, Claude signs the sign-in for current members of your organization. At your instruction as admin, Anthropic sends each member's email address and a unique identifier to the connector, which a third party operates under its own terms. Claude does not confirm multi-factor authentication (MFA). It checks organization membership only, and it doesn't check single sign-on (SSO), MFA, or the connector's own sign-in rules.